Growers using an irrigation-advice app can pick a different Claude model from a dropdown in the middle of a chat. Logs show discarded reasoning, and the developer is about to rewrite the code that stores history.

Check the `reason` first. With the beta header `thinking-binding-controls-2026-08-01`, the Messages API lists each dropped `thinking` block in `input_transformations`. On models with preserved thinking, such as Claude Fable 5.2 or Claude Haiku 5.5, `prefix_binding_mismatch` is the reason showing that the app altered history it had already sent, for instance by truncating turns or re-rendering the system prompt. `model_binding_mismatch` comes from a separate check: the conversation switched to a model that cannot read the block. That is not a bug in the app's code.

```python
history_edits = [e for e in body["input_transformations"]
                 if e["reason"] == "prefix_binding_mismatch"]
```

Rewrite the storage code only if this list has entries.